**I assumed the PayPal connector for Claude only lets an assistant look at account data. Is that right?**

That assumption is too narrow. According to its Claude marketplace listing, the PayPal MCP server lets AI assistants both access and manage PayPal data programmatically. The listing names account information, transaction details and payment processing, and adds "potentially other financial services offered by PayPal." The word "potentially" matters, because those further services are raised as a possibility and are not itemized. The tool list backs up the managing side: alongside lookup tools such as `get_invoice` and `list_transaction`, it includes action tools such as `pay_order`, `create_refund` and `send_invoice`.